A domain entry in a Claude Tag access bundle lets requests to a host through without attaching any credential. The entry takes the host name, and it also needs a port when the service isn't on 443. A new entry allows only read requests, and it stays that way until you change its methods. Domains sit in the bundle's `What's in it` list beside connections, repositories, and plugins.